**`outputStyle` in the TypeScript Claude Agent SDK**

`outputStyle` selects an output style, a saved set of instructions that changes Claude's role, tone, and output format. In the TypeScript Claude Agent SDK it is not a top-level field of `Options`. It goes inside the inline `settings` object passed to `query()`:

```typescript
const options = { settings: { outputStyle: "Explanatory" } };
```

Alternatively, `settings` can point at a settings file that sets `outputStyle`.